**Q: I've scripted two identical Claude API calls to check prompt caching. Both come back fine with no errors. What should actually count as a failure, and how should the script signal it?**

Successful responses don't show that the cache was used. The test is the usage field `cache_read_input_tokens` on the second response, which counts the input tokens served from the cache. If it is zero, the repeat request read nothing from the cache, and your script (a cache probe) should exit with a non-zero status. The rule applies to the second request only, and it assumes that the two requests were byte-identical. If the probe fails on a short prompt, check the minimum cacheable prefix, which differs by model.